**The first content block is not the answer**

Code that treats the first block of a response as the reply text can fail on the Haiku model launched October 7, 2026. The opening block may be a thinking block, and it carries no text unless `thinking.display` is `"summarized"`. A second trap appears in multi-turn code: rewriting the system prompt, the tool list or an earlier turn, and then returning those thinking blocks in the next request, can trigger a 400 error. The leading blocks come from adaptive thinking, which Claude Haiku 5.5 has enabled by default.